Would ordinary shoppers really let software buy things for them? A marketing lecturer preparing a class on consumer attitudes wants a figure to put in front of students. Accenture supplied two in its testimonial for Anthropic's commerce agent blueprint, published in the article "Building commerce agents with Claude." Speaking of today's consumers, Accenture said its latest research revealed that "85% are now open to collaboration with an AI agent and nearly three in four would trust a personal AI agent more than their best friend to make a purchase on their behalf." Both numbers are Accenture's own findings, so the lecturer should credit them to Accenture rather than to Anthropic. Accenture also called this more than a shift in how people shop, saying agentic commerce is rewriting the rules of brand value.